**Q: So a person has to sign off before Claude for Manufacturing starts looking for another vendor? That's how I understood it.**

Yes, that's correct. When the root-cause-capa skill determines that a defect was supplier-caused, the determination needs a human owner. It is a commercially significant claim: it says that a vendor caused a defect, and it starts a search for an alternate source. For that reason the supplier-caused flag, the record that carries the determination forward, has its own `approval_state` field. The plugin's `supplier-quote-request` skill blocks on anything not approved, so an unapproved flag does not get past that skill until someone has approved it.